**Q: What was on Emergent's roadmap?**

At the time of Anthropic's case study, Emergent, whose coding agents are built with Claude, had near-term and medium-term plans. In the near term, it was developing mobile and desktop application capabilities. Two projects were listed for the medium term. One was voice coding, in which users describe applications verbally while Emergent builds them in real time. The other was screen sharing functionality that lets users point at problems for the agent to fix. The case study presents these as work ahead, not as released features.